Dependency installs in a team's environment began failing overnight, and Diego, the build engineer, suspects that somebody switched off outbound access to package managers.

He can check with the Claude Compliance API. An `environment_updated` activity from `GET /v1/compliance/activities` reports networking changes in a `network` entry of its `updates` array, with four optional booleans for egress (outbound traffic). `previous_allow_package_managers` and `current_allow_package_managers` cover package managers; `previous_allow_mcp_servers` and `current_allow_mcp_servers` cover MCP servers. This entry would confirm his suspicion:

```json
{
  "type": "network",
  "previous_value": "limited",
  "current_value": "limited",
  "previous_allow_package_managers": true,
  "current_allow_package_managers": false
}
```

An unset field does not mean `false`. Each boolean is left unset when the networking mode on its side of the change, previous or new, has no such setting.